**Q: If I turn off filesystem isolation in Claude Code's sandbox, do my `denyRead` rules and credential protections still hold?**

Only some of them. With `sandbox.filesystem.disabled` set to `true`, Claude Code stops enforcing:

- `denyRead`, `denyWrite`, and `ask` entries
- deny entries in `credentials.files`, and that includes `mask` entries that fell back to denying
- the list of locations the sandbox hides by default

So a rule such as `"denyRead": ["~/.pgpass"]` no longer keeps a sandboxed command from reading that file. Two credential protections survive: `credentials.envVars` entries, and `mask` entries that were actually applied. If you depend on the path rules, leave `sandbox.filesystem.disabled` at its default of `false`.